The `/claude-api` skill is provided by default in Claude Code, Anthropic's agentic coding tool. It gives Claude detailed, up-to-date reference material for building applications on Claude Managed Agents, and Anthropic highly recommends using it for best practices when setting up a Managed Agents application. The following command starts an interview-driven walkthrough for setting up a new Managed Agent from scratch:

```
/claude-api managed-agents-onboard
```